**Why the Helm default doesn't fit a second cluster on the same MCP tunnel**

Four pods is what two clusters would run if both kept the Helm chart's default of 2, and a Claude Enterprise MCP tunnel allows no more than three tunnel clients in total, one per pod or host. A split such as 2 in one cluster and 1 in the other fits. Lowering the number in a cluster that is already running means applying the change there. The value to adjust is `gateway.replicaCount`.